`CanStartRecording(false, 0)` is the permission check used for local recording in the Zoom plugin's example for the Meeting SDK on Windows. The first argument, `false`, selects local recording, and the second, `0`, stands for the current user. The example calls it on the recording controller only after `IsSupportLocalRecording()` has confirmed that local recording is supported.

```cpp
if (!g_recordController->IsSupportLocalRecording()) {
    std::cout << "Local recording not supported" << std::endl;
    return false;
}

// false = local recording, 0 = current user
SDKError err = g_recordController->CanStartRecording(false, 0);
```